The Flume plugin for Claude, which finds and prices tile and vinyl flooring for US projects, accepts several kinds of starting point for a search. Its marketplace listing says it can find products that look like a photo and can identify the tiles shown in a room photo. It can also find alternatives when a user pastes a product link or gives a product name.